**The `anthropic-user-profile-id` header**

`anthropic-user-profile-id` is an optional string header on `POST /v1/messages`, the Claude Messages API endpoint for creating a message. It carries a user profile ID, and the request is attributed to that profile. The header is meant for cases where your organization makes the call while acting on behalf of some other party.